**Can I replay a finished Managed Agents reply chunk by chunk from the session's event history?**

No. The chunks are the live preview events `event_start` and `event_delta`, and in Claude Managed Agents they exist only on a live stream connection that opted in with `event_deltas[]`. Listing events with `GET /v1/sessions/{id}/events` never returns them, and thread event history doesn't either. History gives you the buffered `agent.message` with the whole text.

Their names mark them out as well. Every other event type follows the `{domain}.{action}` convention, as in `agent.message` or `session.status_idle`, and these two are the one exception. A history reader can rely on dotted names, while a handler on a preview-enabled stream has to accept the two undotted ones.